A systems administrator is asked to roll out Claude's desktop application to a team whose workstations run Fedora and RHEL. He hunts for a package built for those systems and can't find one.

The Linux beta of the Claude desktop app supports only Debian-based distributions today; Fedora and RHEL aren't supported yet. The requirements are Ubuntu 22.04 or later, or Debian 12 or later, on x86_64 or arm64. Other Debian-based distributions that meet them may work but aren't officially tested. For his Fedora and RHEL users, the route is the Claude Code CLI, the command-line version, which runs the same Claude Code engine and supports a wider range of Linux distributions. Its system requirements are worth checking before the rollout.